**Before and after: refactoring a raw Claude event logger that outgrew its purpose**

A small Python script began as a way to watch the events that the Claude API emits while streaming. It used the low-level form in the Anthropic Python SDK, which is `messages.create()` with `stream=True`.

*Before*

```python
for event in client.messages.create(
    model="claude-opus-5-6",
    max_tokens=64000,
    messages=[{"role": "user", "content": "Draft a product description"}],
    stream=True,
):
    print(event.type)
```

For that job the choice was sound. The call's result goes straight into a `for` statement with no `with` block, each event exposes `event.type`, and memory use is lower than with the SDK's higher-level helper.

Then a new requirement arrived: show the description as it is written and keep the complete message afterwards. The raw iterator offers no help with the second half, since the SDK performs no final-message accumulation in this form. The script would have had to stitch the message together itself.

*After*

```python
with client.messages.stream(
    model="claude-opus-5-6",
    max_tokens=64000,
    messages=[{"role": "user", "content": "Draft a product description"}]
) as stream:
    for text in stream.text_stream:
        print(text, end="", flush=True)
    message = stream.get_final_message()
```

Three things changed. The method is now `messages.stream()`, the recommended helper, and the `stream=True` argument is gone. The call is entered as a context manager with `with ... as stream:`, and the loop moved inside that block. Because the helper accumulates state as events arrive, it can expose `text_stream` for the live text and `get_final_message()` for the assembled message.

The original version remains the right tool for a program that wants only raw events and lower memory use.